**Q: Is `/fix-component-async` one of the dependency skills in the UI5 Modernization plugin? I assumed it went with `/fix-cyclic-deps`.**

It isn't; the two fall under different categories. In the UI5 Modernization plugin, which modernizes SAPUI5 and OpenUI5 applications, module dependency resolution is handled by `/fix-cyclic-deps` and `/fix-pseudo-modules`. The skill `/fix-component-async` is paired with `/fix-manifest-json`, and those two handle manifest and component modernization. All four are among the plugin's 19 specialized fix skills, which target specific UI5 linter rule categories, and each one relies on the UI5 linter for detection as well as verification.